**We never used Claude Fable 5.1; our agent runs on a Claude Opus model. Everything I've seen about 5.2 says "from Fable 5.1." Do I have to pass through 5.1 to get instructions that apply?**

Instructions for your starting point exist. The Claude Fable 5.2 and Claude Mythos 5.2 migration guide gives step-by-step directions for three origins: Claude Fable 5.1, Claude Mythos 5.1 and Claude Opus models. The destination can be Claude Fable 5.2 (`claude-fable-5-2`) or Claude Mythos 5.2 (`claude-mythos-5-2`), though Claude Mythos 5.2 requires verification through one of Anthropic's verification programs.

Confirm the move is warranted first. For most workloads, start with the latest Claude Opus model, and go to Claude Fable 5.2 when your evals on a Claude Opus model at higher effort still miss your requirements.